An admin of Claude Enterprise may want to know which company tools matter to members and how much Claude acts within those tools. If the activity turns out to be low, the item to check is whether the chosen connector scope leaves connectors room to create value in members' workflows. The analytics signal behind this reading is connector use, which measures depth of reliance on Claude rather than breadth of adoption.